**Textbook passage: the end of a stream is where the verdict arrives**

An application that streams from Claude sees output before the response is finished, and safety classifiers can stop that response for a possible policy violation. Such a streaming refusal concerns any app that displays text on arrival, acts on partial output, resumes a conversation after an early stop, or follows a Managed Agents session's events.

In the Anthropic Python SDK, the simplest handling has two phases. The first consumes `stream.text_stream` inside `client.messages.stream(...)`. The second calls `stream.get_final_message()` and decides what happens to the history.

```python
client = anthropic.Anthropic()
messages: list[anthropic.types.MessageParam] = [
    {"role": "user", "content": "Explain how SQL injection is prevented."}
]

with client.messages.stream(
    model="claude-opus-5-6",
    max_tokens=1024,
    messages=messages,
) as stream:
    for text in stream.text_stream:
        print(text, end="", flush=True)
    response = stream.get_final_message()

if response.stop_reason == "refusal":
    messages.pop()
    print("\n[The reply was stopped. Please reword your question.]")
else:
    messages.append({"role": "assistant", "content": response.content})
```

When `response.stop_reason` equals `"refusal"`, the user turn is popped and a notice is printed. Any other stop reason leads to `response.content` being stored as an `assistant` message.

This code ends the turn without an answer. An app that wants one can continue on another model through fallback. Server-side fallback places the retry in the API, while client-side fallback places it in the SDK. On Claude Haiku 5.5 only the client-side form exists, and it retries just some of the refusals in a stream.